**Q: My servers are already listed in Claude for Desktop's config. I figure I have to define them all over again for my Spring AI client app in Java. Correct?**

That duplication isn't needed. The Spring AI MCP Client Boot Starter (the `spring-ai-starter-mcp-client` dependency, groupId `org.springframework.ai`) can reuse the configuration that Claude for Desktop already has. Set one property in the client application:

```properties
spring.ai.mcp.client.stdio.servers-configuration=file:PATH/TO/claude_desktop_config.json
```

Replace `PATH/TO` with the file's real location, and keep the `file:` prefix. On macOS, for example, Claude for Desktop's file is at `~/Library/Application Support/Claude/claude_desktop_config.json`.

At startup, auto-configuration reads `claude_desktop_config.json` and automatically creates the Model Context Protocol (MCP) clients from it, so you don't build each `McpClient` yourself.